Attaching roles to an RBAC (role-based access control) Group in an Anthropic organization happens in the admin settings. On the API behind the Anthropic Terraform provider's group resource, that attachment can only be read. Terraform can therefore report which RBAC Role IDs a group has but cannot change them through the `anthropic_beta_rbac_group` resource, where they appear as a list of strings in the read-only attribute `role_ids`.